# Controlling whether Cowork conversations are used to improve Claude

People who use Cowork on a Pro, Max, or Ultra plan can decide whether their conversations contribute to improving Claude. On these three plans, that use of the conversations follows a privacy setting in Claude. Go to **Settings > Privacy** and look for the option named **Help improve our AI models**.